**Subscription or API billing: who can consult a second model in Claude Code**

Whether a Claude Code account is on a subscription or is billed through the API, it can have Claude consult a second, usually stronger model at key points in a task. That consultation executes on Anthropic's own infrastructure, because it is implemented as a server tool, meaning one that runs server-side. The feature is the advisor tool. Since it is deprecated, plans that rely on it should allow for changes in how it behaves, what it costs, and whether it is available.